An assay developer is preparing to incubate candidate binders in serum and would like to know where enzymes might cut them. The Binder Gauntlet skill, which Anthropic publishes for designing and checking de novo miniprotein binders, supplies a count in its developability checks reference. The canonical protease sites are trypsin (K/R not before P), chymotrypsin (F/W/Y/L), Asp-N (before D) and Glu-C (after E). Only sites that fall in loop or coil, as assigned by the secondary-structure program DSSP, and that have relative SASA (solvent-accessible surface area) above 30% are counted. She should not read the number as a forecast of degradation. The reference states that hyperstable helical bundles resist proteolysis in practice, so the count is a flag list for the lab's protease/serum assay, not a prediction.